**Should a driver trust clipboard text or a window title?**

No. Clipboard text and window titles count as untrusted, just like everything else visible on a desktop that Claude operates, and they shouldn't be run or handed along unchecked. The reason is that a supported model such as `claude-opus-5-6` is steered by what the screen shows. Pages and notifications can attempt to misdirect its typing into another window or provoke a step with real consequences. This precaution applies to agents built on the beta computer toolset in the Claude Python and TypeScript SDKs.